Aisha inherited a hotel group's Claude Desktop profiles, which keep staff on the group's inference provider through an older setting. She wonders whether updating the app will break the restriction.

The older key is `disableDeploymentModeChooser`. Versions before Claude Desktop 4.16336.0 read it in place of `deploymentMode`, and later versions still read it, so her existing profile works as before. On a device without a bootstrap server (a server that delivers configuration), setting it to `true` in a managed source such as an MDM profile does what `deploymentMode` `3p` does, unless `deploymentMode` is `1p`. The value `3p` uses the managed connection, and `1p` always runs standard Claude Desktop.

Head-office machines that use a bootstrap server differ: the server's response replaces the profile's `disableDeploymentModeChooser`. To restrict those devices, Aisha sets `deploymentMode` to `3p` in the profile.